**Is there a way to enable Claude Code Review on all our GitHub repos at once? Adding them one by one is getting old, and we create new ones every week.**

Yes. Claude Code Review can cover an entire GitHub organization. An Owner or Claude Ship admin opens **Organization settings > Claude Ship** on claude.ai, clicks **Edit** on the GitHub organization's row in the **Repositories** table, selects a **Review runs** option (the setting for when pull requests get reviewed), and confirms. Coverage extends to the repositories the Claude GitHub App can access there, including ones added later. Spend can rise significantly. You must have connected a GitHub account that owns the organization, the organization must be on github.com, and a monthly spend limit must be set.